`e.tier`, a field of Claude Code's `plugin.register` event, says where a loading mod would run: `prepend`, `user`, `append`, or `builtin`. Every mod a person installs is `user`. A policy mod's fail-closed `.catch` handler, which runs when the load check throws, tests this field on its first line:

```javascript
if (e.tier !== 'user') return next(e)
```

The line hands every mod outside the `user` tier to `next(e)`. As a result, a failed check doesn't stop built-in mods or the mods that the organization lists.